**Questions and answers on testing Zoom integrations**

The answers below come from the testing guide in the Zoom plugin for Claude, published in the partner-built folder of Anthropic's knowledge-work-plugins repository.

*How does one codebase move between a development Zoom app and a production one?*
Environment variables handle it. A `.env.development` file and a `.env.production` file each define `ZOOM_CLIENT_ID`, `ZOOM_CLIENT_SECRET` and `ZOOM_ACCOUNT_ID`, holding the values for the matching app.

*What must a webhook server do for Zoom's endpoint validation?*
Zoom requires webhook endpoints to be validated and sends a challenge event named `endpoint.url_validation`. The server takes `payload.plainToken`, computes an HMAC-SHA256 hash of it with the webhook secret as the key, and encodes the result as hex. Its JSON reply returns the original value under `plainToken` and the hash under `encryptedToken`.

*Can a webhook handler be tested with a simulated event?*
Yes. The guide uses curl to POST a mock `meeting.started` event to the local server's `/webhook` path. The request sends three headers: `Content-Type: application/json`, `x-zm-signature` and `x-zm-request-timestamp`. Its JSON body has `event` and a `payload`, and the payload holds `account_id` and an `object` containing `id`, `uuid`, `topic` and `host_id`. The values in the example, such as the signature `v0=test` and the topic "Test Meeting", are sample data.

*How is verbose logging enabled in the native Video SDK on iOS and Android?*
Set `enableLog` to true on a `ZoomVideoSDKInitParams` object and give `logFilePrefix` a name for the log files. The Android version in Kotlin reads:

```kotlin
val initParams = ZoomVideoSDKInitParams().apply {
    enableLog = true
    logFilePrefix = "videosdk_debug"
}
```

The iOS version sets the same two properties in Swift.